**Which Google Cloud locations work for External Storage**

Only a single region will do for a Google Cloud Storage bucket used as Anthropic External Storage, and it has to be among those listed in the setup guide. A bucket in a dual-region or a multi-region is unsupported. In the Anthropic Terraform provider, you state the bucket's location with a value such as `us-east5` in the `region` attribute, under `provider_config.gcp` on the `anthropic_beta_external_storage` resource.

```terraform
provider_config = {
  gcp = {
    region = "us-east5"
  }
}
```